**I treat a Security posture attestation from the Compliance API as valid unless its state is `review_due` or `setting_changed`. Good enough?**

That blocklist has two holes. It misses `check_passing`, which also means the attestation is not in effect, and it would accept any state you haven't seen, although an unknown `state` must be read as not in effect.

Invert the test and allow only the two values that mean in effect. These are `in_force` and `null`, which appears only on manual controls and means the same as `in_force`. In Python:

```python
def in_effect(attestation):
    return attestation is not None and attestation["state"] in ("in_force", None)
```

The function judges only attestations that the response shows. A `null` `attestation` is a different thing from a `null` `state`, and it does not prove that nobody attested.